Which item, if it slips, moves the closing date? The last line of the "what's blocking" status report in Anthropic's claude-for-legal corporate-legal plugin answers that question:

```markdown
**Critical path:** [The item(s) that, if they slip, push the close date]
```

Above it, every blocking item appears in a table row giving its ID, Item, Due, Status and Days to due. Both the tables and the Critical path line belong to the template for Mode 4 of the closing-checklist skill.